**Q: I'm new to this tool. What does the clinical-trial-protocol-skill tell me at the very end of a full run?**

The full workflow of the clinical-trial-protocol-skill (anthropics/life-sciences repository) closes with a Final Summary. That completion message gives the intervention's name, its type (device or drug) and its indication, followed by the protocol details: design, sample size, endpoints and duration. It lists all completed steps, points to the final deliverable at `waypoints/protocol_complete.md`, and lists the waypoint files, which hold the data saved along the way. The summary also carries important disclaimers stating that an FDA Pre-Sub (Pre-Submission meeting), biostatistician review and IRB approval are required. A thank-you message ends it.